# Which request do I send? Retrieving a telemetry destination on three platforms

Retrieve a Telemetry Destination, a beta organization endpoint of the Claude API, reads one OpenTelemetry destination. It has example requests for three platforms. Every URL ends in `/v1/organizations/telemetry_destinations/` followed by `destination_id`, the single path parameter, a string of the form `tdst_...`. The host and the authentication method are what change.

**If you call the Claude API directly,** use `api.anthropic.com` and send your API key as a bearer token.

```bash
curl https://api.anthropic.com/v1/organizations/telemetry_destinations/$DESTINATION_ID \
    -H 'anthropic-version: 2026-10-21' \
    -H "Authorization: Bearer $ANTHROPIC_API_KEY"
```

**If you use Claude Platform on AWS,** the host includes your region and the request is signed with SigV4 from your AWS credentials. A session token header and an `anthropic-workspace-id` header go along with it.

```bash
curl https://aws-external-anthropic.$AWS_REGION.api.aws/v1/organizations/telemetry_destinations/$DESTINATION_ID \
    -H 'anthropic-version: 2026-10-21' \
    --aws-sigv4 "aws:amz:$AWS_REGION:aws-external-anthropic" \
    --user "$AWS_ACCESS_KEY_ID:$AWS_SECRET_ACCESS_KEY" \
    -H "x-amz-security-token: $AWS_SESSION_TOKEN" \
    -H "anthropic-workspace-id: $ANTHROPIC_AWS_WORKSPACE_ID"
```

**If you use Google Cloud (Anthropic managed),** the host is `claude.googleapis.com`. The path begins with your project, the `global` location, and `claudeOrganization/invoke`, and the bearer token comes from gcloud.

```bash
curl https://claude.googleapis.com/v1/projects/$ANTHROPIC_GOOGLE_CLOUD_PROJECT/locations/global/claudeOrganization/invoke/v1/organizations/telemetry_destinations/$DESTINATION_ID \
    -H 'anthropic-version: 2026-10-21' \
    -H "Authorization: Bearer $(gcloud auth application-default print-access-token)"
```

The direct and Google Cloud requests both use an `Authorization: Bearer` header, but with different credentials: an Anthropic API key in the first case and a gcloud access token in the second. Only the AWS request uses curl's `--aws-sigv4` and `--user` options.